**Full JSON for an MCP completion request on a resource template?**

Here is a complete `completion/complete` message for Model Context Protocol version 2026-07-28. It targets a resource template, meaning a URI with parameters, on a server that declares the `completions` capability.

```json
{
  "jsonrpc": "2.0",
  "id": 3,
  "method": "completion/complete",
  "params": {
    "ref": {
      "type": "ref/resource",
      "uri": "travel://flights/{origin}/{destination}"
    },
    "argument": {
      "name": "destination",
      "value": "Bar"
    },
    "context": {
      "arguments": {
        "origin": "JFK"
      }
    },
    "_meta": {
      "io.modelcontextprotocol/protocolVersion": "2026-07-28",
      "io.modelcontextprotocol/clientInfo": {
        "name": "example-client",
        "version": "1.0.0"
      },
      "io.modelcontextprotocol/clientCapabilities": { "elicitation": {} }
    }
  }
}
```

`ref` identifies the template, with the type `ref/resource` and the template URI. `argument` names the parameter being typed and holds the partial text, here "Bar" for `destination`. `context.arguments` lists parameters whose values are already resolved, here `origin` set to `JFK`. `_meta` carries the protocol version and client capabilities that every request includes, along with the client's name and version.